Tests in anthropics/commerce-agents can be written to need no credentials, because the streaming and `create` client calls have scripted stand-ins and a spy memory store is available too. The suite for the `commerce-common` package, which holds the mechanisms shared by the shopping and merchant agents, starts with:

```bash
pytest commerce-common/tests
```

The module of `commerce_common` that supplies those stand-ins and the spy store is `testing.py`.